**Cowork requirement messages in Claude Desktop on Linux (beta)**

Cowork, the part of the Claude desktop app for longer agentic work, shows a message on Linux when the machine lacks something it needs. The message names the missing piece: QEMU, hardware virtualization (KVM), permission to use `/dev/kvm`, or the `vhost_vsock` kernel module. Fix the requirement that is named, then restart the app. The restart is necessary because the Linux app, which is in beta, checks Cowork's requirements once at launch and does not look again while it is running. If the fix was joining the `kvm` group, log out and back in as well.